**No exception was thrown, so is the tool input sound?**

Not necessarily. Imagine that a model emits a `send_email` argument containing a quotation whose inner quote marks are unescaped, on a tool with `eager_input_streaming: true`. The Python or TypeScript Claude SDK can end the string at the first stray quote, drop what follows and return an object that looks normal. This comes from the tolerant partial-JSON parser both SDKs use to accumulate streamed input. Code should never count on an error being raised; checking the object against the tool's schema before execution is always required.